`us-east-1` was the region that the `anthropic` Python SDK 0.x chose, with a warning, when a Bedrock client had no region configured. That fallback is gone in 1.x. An application lacking a region now stops at the line that builds the client, where a `ValueError` is raised. The change applies equally to the synchronous `AnthropicBedrock()` and the asynchronous `AsyncAnthropicBedrock()`.